A biotech lab's Python helper was meant to give a visiting scientist $750 of Claude spend per month, yet the developer passed `"750"` and the resulting cap was $7.50.

The Spend Limits API, for Claude Enterprise organizations only, expresses money as strings in minor units of the organization's billing currency. For USD the minor unit is the cent, so $750.00 is written `"75000"`. The corrected call in the Python SDK sets a per-user override, a limit that applies to one member:

```python
import anthropic

client = anthropic.Anthropic()

spend_limit = client.beta.organization.spend_limits.set(
    scope={"type": "user", "user_id": "user_01AbCdEfGh"}, amount="75000"
)
print(spend_limit.amount)
```

`scope` identifies the member by `user_id`, and `"user"` is the only scope type accepted. Rerunning the call overwrites the mistaken limit in place. An Enterprise Admin API key with `write:spend_limits` is required.